A sideloaded Office add-in manifest, meaning one installed locally rather than through M365 Admin Center, is stored differently on each platform. On macOS it is a file named `<addin-id>.manifest-*.xml` in each app's `Documents/wef` folder, next to every other add-in. On Windows it is a registry value under `HKCU:\SOFTWARE\Microsoft\Office\16.0\Wef\Developer`, and there is no per-add-in file to delete. The claude-for-msft-365-install `debug` command gives these locations for clearing a stale Claude for Office manifest.